Lucía, a marketing analyst, has drafted a 700-character explanation of when her Claude skill for campaign reports should be used. She worries that it is too long, and she also wants to attach a list of labels and a field of her own invention.

All of that is permitted by the security notes in Anthropic's Complete Guide to Building Skills for Claude. A skill's YAML frontmatter, the block of fields at the top of SKILL.md, may contain any standard YAML types: strings, numbers, booleans, lists and objects. Custom metadata fields are allowed, and so are long descriptions of up to 1024 characters.

Her 700 characters fit within that limit. Her labels can be written as a YAML list, the way the guide's own example does it:

```yaml
metadata:
  category: productivity
  tags: [project-management, automation]
```

Her own field can go under metadata beside these.